**Adding a visibility step to a plugin creation script**

A successful create call in the Claude Enterprise Plugins API does not by itself put the plugin in front of anyone. The plugin begins with no installation settings, so the marketplace it landed in decides its visibility. With no default there, it is `not_available`, meaning hidden. A script can follow the upload by giving the plugin a setting:

```
POST /v1/organizations/plugins/{plugin_id}/installation_settings/{target}
```

The alternative is to set the marketplace's default, reported as `default_installation_preference`, which the new plugin inherits.